**`source`, `sync_status` and `default_installation_preference` are open-ended**

`source`, `sync_status` and `default_installation_preference` are three fields of a plugin marketplace in the Claude API's List Plugin Marketplaces response, available to Claude Enterprise organizations. Each has a set of named values, such as `manual` for `source`, `success` for `sync_status` and `required` for `default_installation_preference`. Those sets are not closed: when a marketplace holds a value that the API does not yet name, the response returns it as stored.